A sales operations analyst is asked to write a short internal note on what a new Claude plugin exposes before her team starts using it for call and deal questions. She needs the exact names of its tools, the named functions that a plugin provides to Claude. The plugin is Sybill, and its listing in the Claude marketplace shows five tools:

```
ask_sybill
list_conversations
get_conversation
list_deals
get_deal
```

The names fall into three groups. Two refer to conversations (`list_conversations` and `get_conversation`), two refer to deals (`list_deals` and `get_deal`), and one, `ask_sybill`, carries the product's name. Those subjects line up with what Sybill's listing says users can ask about after connecting Sybill to Claude: sales conversations, deals and pipeline. For her note, the analyst can copy the five identifiers as written, in lowercase with underscores.